A developer who wants to call Claude from C# has an officially supported library: the Anthropic C# SDK. Applications built around Microsoft.Extensions.AI can reach Claude through its `IChatClient` integration, which handles function invocation as well. Projects that need tool use get it via the Messages API, and projects that need Managed Agents find beta support for that feature. All three capabilities belong to the official Anthropic SDK for C#.